The team behind a competitor-tracking dashboard normally swaps in each new model version on release day. Its research agent runs on Claude Fable 5.1, and Claude Fable 5.2 is next. Claude Platform's cost guidance recommends testing an upgrade on your own tasks before switching, and Anthropic's DeepResearch Bench II results show why.

On that rubric-graded research benchmark, Fable 5.2, run before its release, was cheaper than Fable 5.1 but scored lower at every effort level (the setting that trades cost for intelligence). The comparison uses the 44 tasks that every setting answered and the judge fully graded:

| Effort | Fable 5.2 cost | Fable 5.2 score |
| --- | --- | --- |
| `low` | 61% less | 5.8 points lower |
| `medium` | 54% less | 7.0 points lower |
| `high` | 20% less | 4.7 points lower |

All three score gaps had 95% intervals excluding zero. The team should run both versions on its own research questions and compare quality alongside cost.